**Python: picking out the blocks my browser driver should answer**

*Beginner question. `response.content` is a list of blocks. Which ones belong to the browser, and what if there aren't any?*

Keep the blocks whose `type` is `tool_use` and whose `toolset_name` matches your driver's. With the beta browser toolset in the Anthropic Python SDK, `browser` is your `BetaAbstractBrowserToolset20260801` subclass instance, and it exposes `toolset_name` for this comparison:

```python
calls = [
    block
    for block in response.content
    if block.type == "tool_use" and block.toolset_name == browser.toolset_name
]
if not calls:
    break
```

An empty list means that the response has no call for this driver to answer, and Anthropic's example loop exits with `break` at that point. You need this step only when you run the loop yourself without the tool runner.